**A download link with a token attached**

A stock-photo agency built an MCP server that gives its agent tools for fetching images. One tool answers with a download link, and the developer appends the access token to the link so that it works right away. He assumes the self-hosted Claude Managed Agents server will scrub the token.

The server doesn't always remove an access token that an MCP server writes into an answer such as a tool result. A token left there joins the session history. From the history it reaches the inference provider (the service that answers the server's model calls), workers, the database, the database's backups, and anyone who can read the session.

Deleting the session through the API removes it from the database but doesn't reach copies such as backups. The developer changes the tool so that its answers contain no token.